**Show the Claude for Government Web import banner**

**Show the Claude for Government Web import banner** is a switch on the **Config** page in Claude for Government. Administrators turn it on to remind users to run the Claude for Government Web import, which copies a person's own conversations and projects from the retired web app into Claude Desktop. The switch provides a reminder only, and each user still runs the import themselves.